Maya runs a translation agency and has submitted Message Batches to the Claude API from several scripts over the past month. She kept their IDs in a spreadsheet, but a colleague forgot to add the last few, and now she cannot tell what exists.

The spreadsheet is unnecessary for this. The Claude API's List Message Batches endpoint, documented in the beta API reference, is `GET /v1/messages/batches`. It lists all Message Batches within a Workspace, so the ones her colleague never wrote down appear too. Results come back with the most recently created batches first, which puts the missing entries at the top.

```bash
curl https://api.anthropic.com/v1/messages/batches \
    -H 'anthropic-version: 2026-10-21' \
    -H "Authorization: Bearer $ANTHROPIC_API_KEY"
```

The listing covers one Workspace, and each batch appears in the response's `data` array.